To hear Claude answer out loud and to cut in partway through one of its sentences, a person uses voice mode. Both sides of the exchange are spoken, so no typing is required at any point. A follow-up question can be asked as soon as it comes to mind, and a reply that drifts in an unintended direction can be interrupted before Claude finishes it.